Growth figures of `12.8%` and `-2.1%` appear in Claude's reply in Anthropic's sales-report example, next to revenue of `$842,567.00` and `15,238` units sold. Each value follows the pattern that stood in its field in the prompt's XML template:

```xml
<metric name="total_revenue">$0.00</metric>
<metric name="units_sold">0</metric>
<growth>0.0%</growth>
```

Those stand-in entries, collected here from different parts of the template, are placeholder values, and they show Claude the format for each field.